# How to turn Claude Tag direct messages on or off in Slack

Claude Tag lets Slack members reach Claude in channels and in direct messages (DMs). One toggle, **Allow direct messages**, governs both kinds of DM: the one-to-one conversation with Claude and the group DM among several people. It starts out on.

## Before you begin

- You must be an Owner of your Claude organization to change the toggle.
- The **Enable Claude Tag in Slack** switch must be on. While it is off, the **Edit** control in step 2 is unavailable. Both are on the same page.

## Steps

1. Go to `claude.ai/admin-settings/claude-tag`.
2. Find the **Direct messages** row and select **Edit**.
3. In the dialog, turn **Allow direct messages** on or off.

The change is saved the moment you flip the toggle.

## What changes when the toggle is off

Members can reach Claude only in channels. One-to-one DMs and group DMs both stop getting answers. Billing is affected too: a member who hasn't connected a Claude account can otherwise DM Claude at your organization's expense, and with the toggle off no such DM bills to your organization.

## A switch that doesn't do this job

The **Slack** page under **Claude's access > Channels** has a switch labeled **Respond in all channels**, or **Respond in channels** in some organizations. Turning it off leaves direct messages from members with a connected Claude account untouched, and those members can keep messaging Claude on their own accounts. If the goal is to close DMs for them as well, use **Allow direct messages**.